The owner of a landscaping business approves every bulk mulch order that her scheduling agent proposes. She treats that approval as a brake: as long as she hasn't answered, she believes no crews get rescheduled either.

In a Claude Managed Agents session (beta, header `managed-agents-2026-04-01`) with async tools, where the agent makes tool calls from scripts and continues meanwhile, an approval holds back one call only. The mulch order, whose `evaluated_permission` is `ask`, waits for a `user.tool_confirmation` event from the client. The agent's other work goes on, and that can include the rescheduling. A pending approval can't be relied on to pause the agent.

Her developer also has to make the client cover the whole tool set: it must handle every custom tool that the agent has and every call that can need confirmation.